**Q: MegaScenes Video Generator plugin for Claude: what's in it?**

It includes two components. The first is named "Video Generator Megascenesapp", and it connects to megascenes.com. The second is "motion-title-cards", which is meant for when a person wants animated text cards as a finished MP4; it directs Claude to render the titles and supporting sentences the person supplies with MegaScenes and to hand over the file link. Both appear under "What's included" on the plugin's page in the Claude marketplace. The plugin as a whole is made by MegaScenes, which describes it as a motion card studio.